To keep rate limits from disrupting a launch, Anthropic's team reviewed a customer's implementation before its Claude-powered product shipped. The same customer drew on Claude's documentation for implementation details, with prompt caching given as an example. As a Claude customer case study recounts, that customer was the workflow automation company n8n, and the product was its chat-based AI Workflow Builder.